**Seeing a finding fail the Claude Security check**

A test flaw has to sit in code the product really runs, because one placed in unused code may not be reported. Something obvious works, for example a shell command assembled from a request parameter. It goes into a non-draft pull request that also adds the workflow file, it must not reach preview deployments, and it has to be taken out before the merge. This is the suggested first trial of the GitHub Action for the Claude Security plugin for Claude Code.